**Q: On Firefox my Zoom Video SDK session joins, but audio and video are flaky or blank. Since the join succeeds, my Content Security Policy can't be the problem, can it?**

It can, and the troubleshooting guide in the Zoom plugin for Claude names it as the cause of this symptom. The Content Security Policy (CSP) blocks the WebAssembly execution used by `js_media.min.js`, so the session joins while the media pipeline misbehaves. The guide lists this among pitfalls that came up in production-style transfers from a waiting room to a main session. To fix it, make sure the CSP `script-src` directive includes:

```text
'wasm-unsafe-eval' 'unsafe-eval'
```

Keep the required Zoom domains in `script-src` as well, and allow `worker-src blob:`.